**Q: Can one Claude Agent SDK agent remember earlier turns, cite its sources and look at images? What would the Python setup look like?**

Yes. The stateful research agent in the Claude Cookbook's "one-liner research agent" tutorial combines conversation memory, a citation-aware system prompt and multimodal analysis in one configuration:

```python
from claude_agent_sdk import ClaudeAgentOptions, ClaudeSDKClient

MODEL = "claude-opus-5-5"
RESEARCH_SYSTEM_PROMPT = """You are a research agent specialized in AI.
When providing research findings:
- Always include source URLs as citations
- Format citations as markdown links: [Source Title](URL)
- Group sources in a "Sources:" section at the end of your response"""

async with ClaudeSDKClient(
    options=ClaudeAgentOptions(
        model=MODEL,
        cwd="research_agent",
        system_prompt=RESEARCH_SYSTEM_PROMPT,
        allowed_tools=["WebSearch", "Read"],
        max_buffer_size=10 * 1024 * 1024,
        setting_sources=[],
    )
) as research_agent:
    ...
```

`ClaudeSDKClient` supplies the memory, the system prompt enforces citation formatting, the two tools cover web search and image or document analysis, and the 10MB buffer holds base64-encoded images without overflowing.